**Joiner, mover, leaver: which calls cover each?**

*We sync our HR system to several SaaS tools and now want Claude Platform in that loop. Python preferred.*

Anthropic's Admin API has one call for each stage, all under `client.beta.organization` in SDK releases from August 26, 2026 on:

```python
# Joiner: invite by email
client.beta.organization.invites.create(email="user@example.com", role="developer")

# Mover: change the member's role
client.beta.organization.users.update("user_...", role="developer")

# Leaver: remove the member
client.beta.organization.users.remove("user_...")
```

Your sync will handle two kinds of identifier. An invite is addressed to an email, while the update and removal take the member's `user_...` ID as the first argument. The method for taking someone out of the organization is spelled `remove`.